**Q: Can I rerun the `/etc/synthetic.conf` step whenever I reprovision a Mac for Claude Managed Agents memory stores (beta, self-hosted)?**

Not blindly, because each run appends another line. Inspect the file first with `cat -et /etc/synthetic.conf`, which shows tabs as `^I` and line ends as `$`.

- If a line reads `mnt^ISystem/Volumes/Data/mnt$`, the step is already done.
- If another line starts with `mnt`, stop, because something else defines `/mnt`.
- If the last line doesn't end with `$`, run `echo | sudo tee -a /etc/synthetic.conf` before adding the line.

To add the line, run this once. It creates the file if it's missing, and `\t` writes the required tab.

```bash
printf 'mnt\tSystem/Volumes/Data/mnt\n' | sudo tee -a /etc/synthetic.conf
```